**We're wiring a "Stop" button to `user.interrupt` in Claude Managed Agents. What exactly will it halt when workflows are active?**

It halts only the agent's current turn. In Claude Managed Agents (beta), a `user.interrupt` sent without `session_thread_id`, or with the primary thread's ID, stops that turn and ends no workflow run. A workflow run is the background execution of a program that the agent wrote to coordinate many agents. After the interrupt, the session's runs might pause or might keep running, and their events might not show which happened, so don't label them "stopped" in your UI. If the button should end the runs too, follow up with a `user.message` asking the agent to stop them.

```python
# Python SDK: stops the agent's turn, ends no run
client.beta.sessions.events.send(
    session_id,
    events=[{"type": "user.interrupt"}],
)
```